Someone who wants to search tickets and knowledge-base content, or run Risotto tools, while working in Claude can do so through a plugin in the Claude marketplace. That plugin is called Risotto, and its listing is found at claude.com/marketplace/plugins/risotto, where it can be added to Claude.